**Last month's CA swap errored out halfway. Does that matter for today's tunnel check?**

*Claude Enterprise MCP tunnel, two hosts. We never confirmed which server certificate the second host ended up with.*

It does. A proxy can use an old certificate authority (CA) that the fingerprint command doesn't print. When a CA replacement failed or isn't finished, or a CA was lost, and a proxy might still serve the old server certificate, take the old CA's fingerprint from your records and add it to the list of expected CAs. A proxy on an added host counts just like one on the first host, so your uncertainty about the second host is enough. An Owner helps with this step, then compares the full list with **Certificates** on the tunnel's page.